# Worked example: following one `get_forecast` call through a Python MCP server

This walk-through traces a call to `get_forecast`, a tool in the Model Context Protocol (MCP) weather server tutorial, written with the Python MCP SDK 2.4.0 or higher.

**Validation.** The latitude parameter is declared as `Annotated[float, Field(ge=-90, le=90, description="Latitude of the location")]`. Those bounds are part of the input schema. A latitude of 38.5 passes, while 95 is turned away by the SDK and never reaches the function.

**Two lookups.** The tool first requests the National Weather Service (NWS) points endpoint and stores the response in `points_data`. That response names a second URL under `properties.forecast`, which holds the forecast itself. The helper `make_nws_request` returns parsed JSON, or `None` when the request fails.

```python
forecast_url = (points_data or {}).get("properties", {}).get("forecast")
if not forecast_url:
    raise ToolError("Unable to fetch forecast data for this location.")

forecast_data = await make_nws_request(forecast_url)
if not forecast_data:
    raise ToolError("Unable to fetch detailed forecast.")

periods = forecast_data["properties"]["periods"][:5]
if not periods:
    raise ToolError("No forecast periods available.")
```

The slice keeps only the next 5 periods. A missing URL, missing forecast data or an empty period list each raises a `ToolError`. The client gets that as a tool result marked as an error, which lets the model see the reason for the failure.

**The result.** The periods are copied into `forecast`, an instance of the Pydantic model `Forecast`, and returned twice over:

```python
return CallToolResult(
    content=[TextContent(type="text", text="\n---\n".join(format_period(period) for period in forecast.periods))],
    structured_content=forecast.model_dump(mode="json"),
)
```

The helper `format_period` turns one period into lines of readable text, and `model_dump(mode="json")` supplies the structured copy.